**Keeping a paused Claude turn on the same endpoint**

A turn that paused in a Message Batch should continue in a batch, and one that paused on `/v1/messages` should continue there. This applies to Resumable Messages, the beta (`resumption-2026-10-08`) that continues paused turns with a token. Turns using `speed` or `fallbacks` cannot be taken into a batch at all. For turns in general, crossing from one endpoint to the other in either direction carries a risk: the resuming request might be rejected with `resumption_token_unusable`.